**We run everything through Terraform. Should we still script the Claude Tag API?**

*Q: Our infra is all Terraform, and I was about to write a custom job that calls the Claude Tag API to keep Claude's Slack config in git. Good plan?*

Skip the custom job. A team that already uses Terraform should manage Claude Tag with Terraform instead of calling the API.

Your goal is still a sound one, since keeping Slack configuration in a repository is one of the standard reasons to adjust Claude Tag settings, which control whether Claude is on in Slack and how it behaves. The others are needing Claude on or off in one channel, wanting the same behavior across a workspace's channels, and having to approve each channel before Claude answers there. The Claude Tag API is in beta and limited to Claude Enterprise organizations.